**Troubleshooting adaptive thinking on Claude Opus 5 (Claude API, Python SDK)**

Extended thinking is the feature in which Claude reasons before it gives its final response. These entries cover common setup questions on `claude-opus-5`.

*"I can't find where to set the thinking token budget."*
There is none to pick. Thinking on Claude Opus 5 is adaptive and on by default, and the model decides dynamically both when to think and how much.

*"I want to read the reasoning in the response."*
Add `"display": "summarized"` to the `thinking` parameter of `client.messages.create`. The reasoning text is then returned alongside the final text:

```python
thinking={"type": "adaptive", "display": "summarized"}
```

*"I want to change how much Claude thinks, and I'm unsure where `effort` goes."*
The `effort` parameter is the control for thinking depth, and its location is a gotcha. It does not sit next to the `thinking` block. It goes inside `output_config`:

```python
output_config={"effort": "high"}
```

*"What should the output look like once a tool is involved?"*
Take an agent loop with a `get_weather` tool, where Claude Opus 5 is asked to plan a road trip with two stops while weighing weather and drive time. With adaptive thinking and summarized display set as above, expect thinking blocks that work through the trade-offs, then tool calls that check each city, and at the end a text block that holds the recommendation.